**To avoid pausing the user, we have a side request write the summary and slot it in when ready. Good design for Claude Sonnet 5.5?**

That pattern is background compaction, and on Claude API models with preserved thinking, Claude Sonnet 5.5 included, it is a Tier 3 (recurring) break. Preserved thinking requires replayed `thinking` blocks to match the conversation that preceded them, and the swap rewrites that conversation. Tail-kept compaction, which retains recent turns next to the summary, is in the same tier, and both cost you in every conversation that reaches them. Only the `compact-2026-09-04` beta (on-demand compaction) makes these two append-only. If you aren't using the beta, the recommended shape is simple compaction, done synchronously.